The Enterprise Admin Console holds the switches for Design and Slides, the design and slide deck features of Claude Desktop on third-party (3P). An administrator opens **Organization settings > Desktop 3P > Capabilities** and turns on **Artifacts**, which makes the **Design** and **Slides** switches appear under it. The administrator then turns on **Design**, **Slides** or both and clicks **Save changes**. A group's permission policy offers the same switches, and for that group the policy's settings override the organization's.